The team behind a podcast-hosting site already traces its Ruby backend with OpenTelemetry. When show notes are generated, they want the Claude API work to appear underneath their own "generate notes" step, so the whole job reads as one tree.

OpenTelemetry represents each operation as a span, and spans can contain other spans. To connect Claude API spans to their own traces, the team calls the Anthropic Ruby SDK from inside one of their own spans. The result has three levels: their span contains the SDK span, and the SDK span contains the API span.

```ruby
tracer.in_span("generate_show_notes") do
  client.messages.create(
    model: "claude-opus-5-6",
    max_tokens: 1024,
    messages: [{role: "user", content: "Write show notes for this episode."}]
  )
end
```

Here `tracer` is the team's own OpenTelemetry tracer and `client` is an `Anthropic::Client`. The placement of the call inside the block produces the nesting.